Every morning a dashboard at Samir's media company loads slowly, because its query pulls every column from a large events table and narrows the dates only at the end. Samir, the platform engineer, asks for a rewrite. Three performance rules in the `/write-query` skill of Anthropic's Data Analyst plugin address his case. The first is never to use `SELECT *` in production queries and to specify only the needed columns. The second is to filter early, pushing WHERE clauses as close to the base tables as possible. The third is to use partition filters when they are available, especially date partitions. For Samir's query, that means listing the dashboard's columns by name, moving the date condition down to the events table, and filtering on the date partition if the table has one.